Amazon Bedrock and Claude Models on Google Cloud (Google managed) are the partner-operated cloud platforms for Claude. On both, the cloud provider sends the invoice, and the official prices appear on that provider's own pricing page: https://aws.amazon.com/bedrock/pricing/ for Bedrock and https://cloud.google.com/vertex-ai/generative-ai/pricing#claude-models for Google Cloud. They differ from Claude Platform on AWS, Claude Models on Google Cloud (Anthropic managed) and Claude in Microsoft Foundry, which Anthropic operates and which are billed through a marketplace.